Need the Admin API, a client for a cloud platform, OpenTelemetry spans or a mock client in a Rust program that calls Claude? All four are optional in Anthropic's Rust SDK, currently in beta, and each is gained the same way: find the name of the piece and hand it to Cargo. For the Google managed Claude Models on Google Cloud, for instance, the name is `vertex`. These named pieces are Cargo features, and the command pattern is:

```bash
cargo add anthropic --features <feature>
```